An operations lead at a consulting firm reported Monday's count of active Claude users in Tuesday's meeting. On Friday she pulls the same day again and the number has shifted slightly. Her request for the current day also fails.

Both results are expected from the Claude API's Get Activity Summaries endpoint, `GET /v1/organizations/analytics/summaries`. Data is typically available with a 1-day lag, and the lag varies by query. When a requested date is too recent, the error names the latest available day, so she can adjust the range. Figures may also be revised by a few percent over the following days. She can therefore label recent days as provisional and fetch them again before quoting them. The endpoint serves organizations on a Claude Enterprise plan and requires an API key with the `read:analytics` scope.